Model choice, effort, re-running failures at a higher setting, budgets and caps, and an elapsed-time clock are the five levers that position a single Claude model between cost and intelligence. They are tradeoffs, exchanging one for the other. That sets them apart from free wins on Claude Platform, such as prompt caching and batch processing, which cut spend without touching quality.